"Just use Bedrock, that's what we had to do," a friend tells the developer of a board-game rules assistant, who was about to sign up for Claude Platform on AWS. The developer wants to know whether that advice applies to everyone or only to some companies.

It depends on a short list of conditions. Claude in Amazon Bedrock is the right pick over Claude Platform on AWS when an organization:

- needs Claude to be operated by AWS,
- requires FedRAMP High, or
- needs AWS to be the sole data processor.

The last two come up for some organizations in regulated industries. Bedrock suits these cases because it runs entirely on AWS-controlled infrastructure with AWS as the operating party. Claude Platform on AWS is operated by Anthropic, which is also its data processor for inference inputs and outputs. The rules assistant has none of the three requirements, so these conditions don't push it toward Bedrock.